**Printing only what Claude said**

Priyanka, a museum's part-time web developer, logs every object her Claude Agent SDK session emits. She wants only Claude's words on screen, plus a sign that the response has finished.

The text sits in blocks inside assistant messages, and the result message carries a `subtype`, such as `success`. TypeScript code checks `type` fields and loops over `message.message.content`:

```typescript
if (message.type === "assistant") {
  for (const block of message.message.content) {
    if (block.type === "text") console.log(block.text);
  }
} else if (message.type === "result") {
  console.log(message.subtype);
}
```

Python code checks classes imported from `claude_agent_sdk` and loops over `message.content`:

```python
from claude_agent_sdk import AssistantMessage, ResultMessage, TextBlock

if isinstance(message, AssistantMessage):
    for block in message.content:
        if isinstance(block, TextBlock):
            print(block.text)
elif isinstance(message, ResultMessage):
    print(message.subtype)
```

These checks go inside the `for await` loop over `query()` in TypeScript and inside the `client.receive_response()` loop in Python.